The Sessions and Runners lists for cloud sessions gained a status filter in the Claude Code 2.1.296 release on October 9, 2026. These lists sit on the Activity tab of a self-hosted environment in admin settings. The filter is not limited to a single choice, since several statuses can be picked at once.